**About 70 GB: loading EDGAR onto an Archil disk**

About 70 GB of disk and an hour or two are what a complete data load costs in the Archil EDGAR demo from anthropics/claude-quickstarts. Part of that total is `companyfacts.zip` (18 GB, 20k files holding every XBRL financial fact) and `submissions.zip` (5 GB, about a million JSON files with each company's full filing history). Setting `EDGAR_FROM=2021q1` limits the quarterly series to five years, and a second run downloads only quarters that are missing. Every SEC download must carry a `User-Agent` naming you, supplied through `SEC_USER_AGENT` in `.env`. A single sandbox holding an exclusive mount does the work, driven by `seed.py`.